A Portland business owner reads his morning brief, sees a meeting listed at 11:00, and learns too late that it began at 8:00. He wants to know how a calendar entry could be read three hours off.

The chain-seams guide in Anthropic's Small Business plugin notes that no skill in the plugin had any rule about time zones, although briefs, invites and reminders all print times. It illustrates the risk with one calendar for a business in Portland. Every event carried an offset of `-04:00` (Eastern), each event's own `timeZone` field said `America/Los_Angeles`, and the calendar's default zone was `America/New_York`. An 11:00 in that payload is 08:00 in Portland. A brief that prints the wall-clock digits is therefore three hours wrong, and wrong in the direction that makes the owner late.